**Are there restrictions on the custom callback path in the MCP Inspector web client? I was going to use `/api/callback` or `/callback.html`.**

Neither of those is valid. The MCP Inspector web client's custom OAuth callback path, set under **Client Settings → OAuth Redirect → Callback path** and saved as `oauthCallbackPath` in `client.json`, has to be a plain path that begins with `/` and also meets four conditions:

- It is not `/` itself.
- It does not end in a file name with an extension, which rules out `/callback.html`.
- It does not start with `/api`, which rules out `/api/callback`.
- It is not `/healthz`.

A path such as `/callback` satisfies all of them.